The share of respondents saying employees spent more time learning new skills after AI agents were deployed climbed with company size: 63% at startups and small and mid-sized businesses, 71% at mid-market companies and 74% at enterprises. Strategic or creative work followed the same order, at 57%, 65% and 70%. Enterprises thus led on both measures in the 2026 State of AI Agents Report, a guide on claude.com.